A children's bedtime-story app sends "keep going" after `claude-opus-5-5` breaks off mid-paragraph with no usable token, and the next part ignores the half-written paragraph entirely.

This follows from how Resumable Messages (beta on Claude Platform, header `resumption-2026-10-08`) handles asking Claude to continue. The new `user` message goes after the turn's complete blocks, and `claude-opus-5-5`, like any supported model, doesn't see the incomplete block. To make the broken paragraph visible, the developer copies its text into a `text` block placed last in the `assistant` message.

That copy is the final step of preparing the turn, which must happen before sending. Earlier steps supply a `tool_result` for each `tool_use` block that wasn't skipped and remove leftover server tool, MCP tool and `connector_text` blocks.